**Skip "Generate environment key" when the endpoint is AWS**

Setting up a self-hosted Claude Managed Agents (beta) environment normally includes creating an environment key in the Console. On Claude Platform on AWS that key is of no use, because the AWS endpoint does not accept it. Give the worker AWS-side credentials: an API key from the AWS Console, or IAM with SigV4. Setup also includes attaching a managed policy to the worker's principal, namely `AnthropicSelfHostedEnvironmentAccess`.